Beta on `claude-fable-5-2`, beta on `claude-opus-4-8`, beta on `claude-haiku-4-5-20251001`: the status repeats for each supported model, with none listed at a different stage. The choice of model therefore has no bearing on the release status of the container in which an agent's session runs. The feature with this uniform status is the cloud sandbox in Claude Managed Agents, set up through an environment of `type: cloud`.